Last month a board-game publisher's designer built a scoring calculator as an artifact in a claude.ai chat, and an internal showcase page stored its version ID. Today the page's fetch fails:

```text
Artifact version not found: 'claude_artifact_version_01KmNpQrSt3UvWxYz5AbCdEfG'
```

This is a 404 `not_found_error` from the Claude Compliance API, and switching to the other artifact endpoint won't help, since both return this message when the ID matches no readable artifact version. The designer's chat is the first place to look. Artifacts are usually deleted with the chat they were created in, and that includes a user deleting the chat in claude.ai, although exceptions exist.

The developer looks up the chat with Get chat messages. A populated `deleted_at`, or a `claude_chat_deleted` activity naming the chat, means the content is gone and the showcase entry can be removed.